To see marketplace plugins you haven't installed in Claude Code, plus those installed only for other projects, request them in the JSON plugin list. A parser should then expect one object with two fields, `installed` and `available`, in place of the usual array. Entries under `available` are identified by `pluginId` in `name@marketplace` form and also carry `name`, `marketplaceName`, and `source` (an object, or a string for a relative path). `installCount`, `version`, and `description` show up when values exist. The flag is `--available` on `claude plugin list`, paired with `--json`.

```bash
claude plugin list --json --available
```